Three engineers wrote the instructions for an invoice-processing tool, each in a different vocabulary. One says to "pull" a value from a "box," another to "retrieve" it from an "element," and the third to send it to a "route" or a "path." All of them mean the same few things.

When such text becomes an Agent Skill, the `SKILL.md` instructions that Claude reads once the Skill is relevant, it should use one term per concept from start to finish. Consistent terminology helps Claude parse and follow instructions. For this tool the edit is direct:

- Always "API endpoint," never mixed with "URL," "API route," or "path."
- Always "field," never mixed with "box," "element," or "control."
- Always "extract," never mixed with "pull," "get," or "retrieve."

The team picks its terms once and then revises all three authors' passages so that they match.